**Q: We have some workloads on Claude Mythos 5.1 and others on Claude Mythos 5.2. Among bedrock-runtime, Claude Platform on AWS, Google-managed Google Cloud and Foundry, where can both take a new system instruction partway through a chat?**

Three of those work for both versions. Claude Mythos 5.2 and Claude Mythos 5.1 support mid-conversation system messages, meaning `role: "system"` entries appended to the Messages API `messages` array, on Claude Models on Google Cloud (Google managed), on Microsoft Foundry (hosted on Anthropic), and on Amazon Bedrock (bedrock-runtime). The bedrock-runtime route requires InvokeModel, as Converse isn't supported. Two options list neither model for this feature: Claude Platform on AWS and Microsoft Foundry (hosted on Azure).